One bad value could make Claude Code discard a settings layer, and version 0.3.325 of the Claude Agent SDK for TypeScript guarded against that outcome. A call that carries such a value is rejected as a whole: it applies no settings at all, and whatever previous calls had set stays in place. The function that gained this behavior was `applyFlagSettings()`.